After a week of experimenting, a real estate agent named Graham has a Claude Cowork history cluttered with trial runs. He wants them gone, some individually and some in a batch, and he's curious whether removing them from view also removes them from Anthropic's systems.

Cowork tasks can be deleted at any time with the "Delete" option. For a single task, Graham clicks "⋮" next to it. To clear several, he selects them in his Tasks list and clicks the trash icon. The removal happens on two timelines. A deleted task leaves his task history immediately, and it is deleted from Anthropic's backend storage systems within 30 days, in accordance with Anthropic's data retention periods.